**Inline agents: no definition, borrowed MCP servers**

An inline agent in Claude Managed Agents (beta) is an unsaved agent, defined when work is handed out. Having no agent definition, it uses the MCP servers and tools of the agent that the session runs, and declaring fewer servers can't limit it. To permit only listed agents, disable `inline_agents` under both settings and list at least one agent in each:

```json
{
  "multiagent": {
    "type": "multiagent_20261001",
    "subagents": {
      "type": "enabled",
      "inline_agents": { "type": "disabled" },
      "predefined_agents": ["agent_01J8XkN5uT3vHpLqRfWdY2"]
    },
    "workflows": {
      "type": "enabled",
      "inline_agents": { "type": "disabled" },
      "predefined_agents": ["agent_01Lm4cV8yQ2tNs7XbKdR5h"]
    }
  }
}
```

The `multiagent_20261001` type is not available on Amazon Bedrock.